The plan for the `terraform destroy` that removes Anthropic's grants has three tests to pass for a customer-owned Google Cloud bucket in Enterprise Frontier Safeguards (EFS, in beta). It must add nothing, it must change nothing, and everything it destroys must be a `google_storage_bucket_iam_member` resource. Check the plan against all three. Disabling the bucket's encryption key does not replace this step: with the key disabled, Anthropic's access continues, because the accounts can still list and delete.